Fable and Mythos models on Microsoft Foundry have on-demand compaction listed under just one hosting option. Claude Fable 5.2, Claude Fable 5.1, Claude Fable 5, Claude Mythos 5.2, Claude Mythos 5.1 and Claude Mythos 5 all appear for Microsoft Foundry (hosted on Anthropic). Microsoft Foundry (hosted on Azure) lists no model from either family for the feature. On-demand compaction is a Messages API beta, enabled by `compact-2026-09-04`, in which Claude summarizes a conversation when the application asks.